Secure by Design practices are among the measures Anthropic recommends adopting in "Preparing your security program for AI-accelerated offense," as part of its recommendation to find bugs before shipping them. Anthropic refers to CISA's pledge commitments and lists three of them: multi-factor authentication by default, no default passwords, and transparent vulnerability reporting. In Anthropic's words, these commitments are "a reasonable minimum bar."